**True or false: five claims about streaming with the Anthropic Java SDK**

Each statement concerns Java code that streams a reply from the Claude Messages API, where the reply arrives as events that carry deltas (small increments of content).

**1. "Once I stream, assembling the full reply from deltas is my job."**
False. `com.anthropic.helpers.MessageAccumulator` builds the final message from the events, so the deltas shouldn't be joined by hand.

**2. "The accumulator is only a text buffer."**
False. Besides the content, the message that it assembles has the tool calls, the stop reason and the usage. A string made by concatenating text deltas has none of those three.

**3. "Beta requests have an accumulator class of their own."**
True. A stream opened through `client.beta().messages()` is paired with `BetaMessageAccumulator` in place of `MessageAccumulator`.

**4. "A streamed request can still end in a typed structured-output result."**
True. Structured output is a reply typed as a class such as `BookList`. After the stream finishes, the class is passed to `message`:

```java
var typedMessage = accumulator.message(BookList.class);
```

The call gives the typed message.

**5. "The streaming tool runner filters out every defective tool call."**
False. The tool runner is the SDK helper that executes the tools Claude calls, and `toolRunner.streaming()` is its streaming form. It handles two defects in opposite ways:

| Defect in the tool call | What `toolRunner.streaming()` does |
|---|---|
| Cut off by `max_tokens` | Skips the call |
| Input is invalid JSON | Runs the call |

Because of the second row, a tool used with the streaming runner checks its own input.